Moving chats into projects is a Claude capability that the Claude changelog lists as in beta on Pro, Max, and Ultra plans. As described there, it applies to a user's own chats, and the destination is one of that user's private projects. The changelog's wording is: "You can now move your own chats into your private projects."